The owner of an escape-room venue wants a small back-office editor for the puzzle notes that the hint agent relies on: browse them, add one, open it, fix a clue, throw it away. The developer needs one API call behind each of those actions.

Claude Managed Agents (beta) keeps such notes as memories, text documents of up to 100KB inside a memory store. Five operations cover them, split over two URLs:

```
GET    /v1/memory_stores/{memory_store_id}/memories              ListMemories
POST   /v1/memory_stores/{memory_store_id}/memories              CreateMemory
GET    /v1/memory_stores/{memory_store_id}/memories/{memory_id}  GetMemory
POST   /v1/memory_stores/{memory_store_id}/memories/{memory_id}  UpdateMemory
DELETE /v1/memory_stores/{memory_store_id}/memories/{memory_id}  DeleteMemory
```

Browsing and adding use the collection URL. Opening, fixing and discarding use the URL ending in the note's `mem_...` ID. Both adding and fixing are `POST` requests, and the presence of the ID decides which operation runs. These calls take the `agent-memory-2026-07-22` beta header.